**`resources` in a List Sessions (Amazon Bedrock) item**

`resources` is the array of memory stores attached to a session, as returned by List Sessions, the beta Claude Managed Agents endpoint on Amazon Bedrock. Each entry has three fields: a resource `id` beginning with `sesrsc_`, a `memory_store_id` beginning with `memstore_`, and a `type` of `"memory_store"`.

```json
{
  "id": "sesrsc_011CZkZB2nPq8yVxKdE4wQ1a",
  "memory_store_id": "memstore_01Wf3kQ8tZxB2mVr7HcJ4aNd",
  "type": "memory_store"
}
```

The list shows no other resource kind, so a session with only other kinds has an empty array. Retrieve the session to read every resource in full.